Illustrative Mathematics (IM) is a curriculum that the math reference of Anthropic's `k12-lesson-differentiation` skill singles out in a copyright rule. Claude is told not to reproduce IM's student-facing text verbatim. The rule names three kinds of IM material: problem contexts, activity narratives and cool-down prompts. When any of these come from IM materials, they must be rewritten as original content.